A freelance developer, Idris, built a contract summarizer for a client on the Claude API. The client asks a simple question: how much text goes in compared with how much comes out? Idris was about to write a script that sums counts from every response.

The Claude Console shows this on the Usage page at platform.claude.com/usage. The page draws a chart of input token counts (what is sent to the model) and output token counts (what the model generates). It also gives usage statistics: the total input tokens and total output tokens for whichever filters are selected. Idris picks the summarizer's API key and the month in question, then reads the two totals directly. When he changes a filter, the chart and totals change with it. Viewing the page takes the Developer, Billing, or Admin role.